**Letting common failures decide what a Claude prompt demonstrates**

Start from the cases where a prompt most often fails, because those are the cases to demonstrate with a sample input and the correct output. Relevance is the other criterion: whatever is demonstrated should belong to the specific task, so a meal plan prompt shows meal plans and a tweet sentiment prompt shows tweets. Both criteria are best practices for picking the examples used in one-shot or multi-shot prompting with Claude.